**Using Claude's workspace from a browser or phone**

Someone who wants Claude's workspace on the web or on a mobile device, rather than in the desktop application, needs remote sessions, and should first confirm that their plan offers them. On a computer, the same workspace can be opened in the Claude Desktop app. The name of this workspace is Cowork.